**How a thin summary can erase a boundary: client-side compaction on Claude Fable 5.1**

Picture a coding session in which the user says early on, "Don't touch the billing module." Later the model tries a caching approach, hits stale results, and abandons it. The application then compacts the conversation itself, swapping the long history for a summary. If that summary reads only "working on performance improvements," the new context window knows neither the boundary nor the dead end.

Claude Fable 5.1 responds well to an explicit list of what a summary has to retain. Server-side compaction supplies such direction already, so this task falls to applications that compact on the client. The recommended prompt starts "Summarize the transcript inside <summary></summary> tags." and aims for a summary that lets a fresh window continue with no repeated work and no need to be given the constraints again. The first three of its six items cover this session:

```text
(1) any difficulties or problems that came up, and how they were handled or resolved; (2) any possibilities, options, or approaches that were raised, tried, or set aside, and why; (3) anything that was asked for, decided, agreed, ruled out, or established as a preference, constraint, or boundary — stated exactly;
```

Item 1 captures the stale results, item 2 captures the discarded caching idea with its reason, and item 3 carries the billing restriction in exact terms.

Exact wording also supports the system prompt block headed "# Delivering work", which tells Claude Fable 5.1 that the user's request or approved plan sets the scope and must not be quietly narrowed, widened, or swapped. Under that block, a change to a file the task didn't require is only suggested at the end, and risky or destructive actions wait for the user's go-ahead.